Transcripts and Safety Cases are data types whose encryption in your bucket comes from the bucket's key alone. This holds for a Claude Console workspace that uses customer-owned storage together with a customer-managed key (CMEK), the key from your key management service that you attach to the workspace. The CMEK doesn't encrypt them there. Sealed Safety Data differs, since both keys encrypt it.